Changing who owns a Zoom account takes a `PUT` request to `/accounts/{accountId}/owner`, the operation called `UpdateTheAccountOwner` in the Zoom Accounts API. Domain information is retrieved with `GET`: managed domains come from `/accounts/{accountId}/managed_domains` and trusted domains from `/accounts/{accountId}/trusted_domains`. In `references/accounts.md`, the inventory in the Zoom plugin for Claude, those two lookups carry the operation IDs `accountManagedDomain` and `accountTrustedDomain` respectively.